# How to guard both sides of a Claude Haiku 5.5 call in Python

A thin wrapper around Claude API calls is a convenient place to absorb the differences between Claude Haiku 4.5 and Claude Haiku 5.5. It has an outbound half and an inbound half.

**Outbound.** Strip the three sampling parameters, since any of `temperature`, `top_p`, and `top_k` can produce an error on Claude Haiku 5.5. Then check who speaks last. The final entry in `messages` has to be a user turn, because an assistant prefill (a reply that the caller starts on the model's behalf) is rejected with an error.

```python
def strip_sampling(request: dict) -> dict:
    for name in ("temperature", "top_p", "top_k"):
        request.pop(name, None)
    return request
```

**Inbound.** Adaptive thinking runs by default on Claude Haiku 5.5, even for requests that say nothing about thinking. The first content block may therefore be a `thinking` block, and there may be several before the answer. Filter on `type` and ignore position.

```python
def read_reply(stop_reason: str, blocks: list) -> list:
    if stop_reason == "refusal":
        raise RuntimeError("Request declined")
    answer = [b for b in blocks if b["type"] != "thinking"]
    if not answer:
        raise RuntimeError("Only thinking returned; check max_tokens")
    return answer
```

The first branch exists because safety classifiers on Claude Haiku 5.5 can decline a request. Server-side fallback isn't available, so `stop_reason: "refusal"` is the client's to handle. While there, delete prompt instructions that tell the model to write out its reasoning.

The second branch catches a tight limit. A `max_tokens` value from Claude Haiku 4.5 is still accepted, but thinking tokens are deducted from it, and a small one can run out before any text appears. The output ceiling is now 128k tokens, up from 64k.